**What am I allowed to type as a tag value on a Claude project? One with an emoji got refused.**

A project tag value in Claude Enterprise (beta) can be up to 256 characters long, and spaces and commas are fine. What gets rejected is any value that relies on invisible characters. Combined emoji fall into that group, as do some Persian or Sinhala words, so a combined emoji is the likely cause of your refusal. A plain code such as `CC-1042` avoids the problem.

The rules for the tag's name are different from the rules for its values. A name like `cost_code` is lowercase with no spaces, and it can't be changed later.